The `env` block of a project-level `.claude/settings.json` lost the ability to set certain variables in Claude Code 2.1.251. It no longer sets `CLAUDE_CONFIG_DIR`, `CLAUDE_CODE_TMPDIR`, or `TMPDIR`/`TMP`/`TEMP`. Three other places remain available for these variables: the shell, user settings, and managed settings.